Samuel, a sales operations analyst, opens a message from his finance team and asks for a summary. Outlook answers "Claude is unavailable for this email". His teammate sees something else on mail she receives: "Can't check this email's label".

Both messages in Claude for Outlook appear because their organization blocks sensitivity labels, meaning it keeps Claude off email that carries certain labels. The messages indicate that the email has a blocked label or that Claude could not check its label.

The teammate's message has one known cause to raise with IT. In organizations that block sensitivity labels, people see "Can't check this email's label" on received email until Microsoft Graph consent is granted. That consent is the one-time, tenant-wide approval through which the add-in reads mail and calendar data, and a Global Administrator or a Cloud Application Administrator can give it.